A developer of a hotel concierge bot adds "The current time is 14:32:07" to the top of the system prompt so that the bot can discuss check-out times. Answers stay correct and no error appears, yet replies get slower and more expensive.

The cause lies in how prompt caching works on the Claude API. Caching cuts latency and cost significantly, but only when the beginning of the prompt matches a recent request byte for byte. A timestamp interpolated into the system prompt changes those bytes and can silently invalidate the cache. Reordering a tool or editing an earlier message can do the same.

To find which of these happened, the developer can use cache diagnostics: include a `diagnostics` object on each request, with `previous_message_id` set to the prior response's `id`. The API then reports whether the requests diverged in the model, system prompt, tools, or message history.